Volunteers for a city tree survey upload spreadsheets of trunk measurements, and the app's developer wants Claude to return growth charts and cleaned-up files. Her first plan is a small server that executes whatever script Claude writes. The code execution tool on the Claude API removes that server: Claude gets a secure, sandboxed container in which it runs Bash and Python, issues system commands, writes code, and creates or edits files. Data analysis, visualizations, complex calculations and uploaded-file processing all happen inside the API conversation. In the Python SDK:

```python
client = anthropic.Anthropic()

response = client.messages.create(
    model="claude-opus-5-6",
    max_tokens=4096,
    messages=[{"role": "user", "content": "Use the code execution tool to calculate the mean of these trunk diameters: [31, 44, 28, 52]"}],
    tools=[{"type": "code_execution_20250825", "name": "code_execution"}],
)
```

The tool is not eligible for ZDR (zero data retention), and container data is retained for up to 30 days.